Known patterns of secrets, file paths, email addresses, and other personal information are redacted locally before Claude Code transmits details of its internal failures. What is sent, over TLS, is error messages and stack traces from Claude Code itself, and the recipient is a third-party service that tracks errors. These transmissions are Claude Code's error reports, and the environment variable setting `DISABLE_ERROR_REPORTING=1` stops them.